The owner of a family-run hardware store learns best when someone shows her how a thing works, but she cannot always leave the shop to attend a class.

Anthropic offers small business owners three ways to learn alongside Claude for small business, its set of ready-to-run workflows. The first is the Claude SMB Workshop, a hands-on session held in person. Past workshops took place in Raleigh, NC; Tampa, FL; Bentonville, AR; Savannah, GA; and Memphis, TN. The second, for owners who can't make a workshop, is a partner-led virtual webinar. Past webinars were held with Atlassian, Alignable, TikTok, Clay and Xero. The third is the AI Fluency course, which is free. The named events are past ones, so she would check the Claude for small business page for new dates.